**Our GitOps tool auto-syncs the sandbox chart for self-hosted Claude Managed Agents. I paused it for the `v1beta1` migration on GKE. Can I resume it right after the last `kubectl` command?**

Finishing the commands isn't the condition. Any automated sync, with Argo CD's as one example, has to be off for the move from Agent Sandbox `v1alpha1` to `v1beta1`, and it stays off until the source that it syncs from matches the changes you made.

For example, the move has you remove `gke.sandboxAPIVersion` from each environment's sandbox values file, `cma-values.yaml`, if you set it, and check that any `image.tag` or `image.references` matches the server's release. Get changes like these into the synced source first, and then turn the sync back on.